A test engineer has a check that runs when Claude is about to finish its work. When the check finds something left undone, she wants to pass Claude a note and have it continue. She does not want the note to appear as a failure of her own script.

Claude Code 2.1.163 made this possible for two kinds of hook, Stop and SubagentStop. From that version, either one can return the field `hookSpecificOutput.additionalContext`. What the hook returns there gives Claude feedback and keeps the turn going, and it is not labeled a hook error. Her Stop hook can place its note in `hookSpecificOutput.additionalContext`, and a SubagentStop hook can use the same field in the same way.